**Checking memory stores from a terminal**

With an Anthropic API key stored in `ANTHROPIC_API_KEY`, one shell command fetches the first page of memory stores from the Claude API. The key is sent in an `Authorization: Bearer` header, next to the version header and the beta header:

```bash
curl https://api.anthropic.com/v1/memory_stores \
    -H 'anthropic-version: 2026-10-21' \
    -H 'anthropic-beta: agent-memory-2026-07-22' \
    -H "Authorization: Bearer $ANTHROPIC_API_KEY"
```

No query parameters are set here, so the defaults apply: up to 20 stores, with archived ones excluded. The operation behind this command is the beta List Memory Stores endpoint, `GET /v1/memory_stores`.